**Q: I run our Claude Platform org and want to see how much the team actually uses Claude Code. Is there an endpoint for that, and what key does it take?**

Use the Claude Code Analytics API. It tracks Claude Code sessions, code changes, and tool usage for organizations on the Claude Platform. The metrics are daily and per user: sessions, lines of code, commits, pull requests, tool acceptance, and estimated cost by model.

The API is part of the Admin API, and you call it with a Console Admin API key, which starts with `sk-ant-admin01-...`. An organization admin creates that key on the Admin keys page in the Claude Console. This key cannot call the separate Claude Enterprise Analytics API, which takes an Analytics API key created in claude.ai.